Tomasz administers the Claude Console organization for a game studio. He has a spreadsheet of role changes for the new quarter: two designers, a bookkeeper, three programmers, and a team lead who is supposed to become an administrator. He'd like to run them all from one script.

Most of the list fits the beta Update User endpoint of the Claude API, `POST /v1/organizations/users/{user_id}`. For Console and API organizations, its `role` body parameter accepts `user`, `developer`, `billing` and `claude_code_user`. The bookkeeper's change, for instance, would send:

```json
{"role": "billing"}
```

The team lead's promotion has to come out of the script, because the `admin` role cannot be assigned through the API. Tomasz should also leave `managed` out, since that value is listed for Claude Enterprise organizations, not for Console and API organizations.